`toolChoice` in Java and PHP, `ToolChoice` in C# and Go, and `tool_choice` in the request body all name the same Claude API setting. Claude Sonnet 5.6 doesn't support its `any` and `tool` types, which force tool use. The Messages API and the token counting endpoint both respond with a 400 error:

```text
tool_choice: type "tool" and "any" are not supported for this model.
```

Look for these two types when you migrate from Claude Sonnet 5, Claude Sonnet 4.6, Claude Sonnet 4.5, Claude Sonnet 4, Claude Haiku 5.5 or Claude Haiku 4.5.